`serviceAccountToken` is the source, inside a Kubernetes `projected` volume, that supplies a pod's token for Claude Workload Identity Federation (WIF). It writes a fresh JWT to the mount path and rotates it before `expirationSeconds` runs out. Its audience and lifetime should be what the federation rule expects.

```yaml
volumes:
  - name: anthropic-token
    projected:
      sources:
        - serviceAccountToken:
            audience: https://api.anthropic.com
            expirationSeconds: 600
            path: token
```

The container then mounts the volume read-only:

```yaml
volumeMounts:
  - name: anthropic-token
    mountPath: /var/run/secrets/anthropic.com
    readOnly: true
```